Nadia administers Claude Tag, Claude's presence in Slack, for an engineering group. She wants Claude to read metrics, but the infrastructure lead holds the Datadog key, and her plan so far is to ask him to paste it into a message so she can type it in herself.

A setup link removes that step. A Claude Tag connector gives Claude its own credential for a tool, and the person holding the secret can submit it directly. Nadia, who has the **Owner** role or the **Claude Tag Admin** permission needed to add connectors, opens the service's connect form and clicks **Copy setup link for another admin**. Despite the button's wording, the lead needs no admin role: he opens the link, signs in to the Claude organization and enters the credential. Links work only for Bearer and Basic credential types without path prefixes, and the credential stays inactive until Nadia approves it.